The Brand Agent is one of three agents in Mutiny's sales-asset platform. It operates against a live browser to understand a customer's website and builds a taxonomy of the customer's visual identity: fonts, button styles, color palettes, spacing and what CTO Nikhil Mathew called "the feel of the brand." Mutiny generates fully branded assets in a single shot from just a website URL. Mathew said the goal was "to make it so anybody could onboard to Mutiny and within minutes create something in their brand."